**We replay transcripts that a partner generated under their own account. Does the reasoning carry over?**

*They ran Claude Fable 5.2, sent us the full message history, and our requests return normally.*

A normal response doesn't tell you that the reasoning survived. Thinking blocks, the parts of an assistant turn that hold the model's reasoning, are tied to the producing account when they come from Claude Fable 5.2 or Claude Mythos 5.2. They work in that account and in accounts linked to it. If your account isn't linked to your partner's, the API removes each of those blocks before the model receives the request. No error is raised and the call succeeds, but the model answers without those blocks.